Dashboard figures can be money, percentages or plain counts, and Anthropic's `/build-dashboard` skill (data plugin, knowledge-work-plugins repository) covers those with the format names `'currency'`, `'percent'` and `'number'`. A percentage comes out with a single decimal place followed by `%`, using `toFixed(1)`. Passing a format outside those three yields the unformatted result of `value.toString()`. The helper that makes this choice takes the value and the format name and is called `formatValue`.

```javascript
function formatValue(value, format) {
    switch (format) {
```